A worker is the program in self-hosted Claude Managed Agents that receives work from the server and runs the agent's shell and file tools inside a sandbox. You operate those sandboxes yourself, together with the server and its database. Network access is inherited in full: any command that the agent issues through the worker can reach exactly what the worker can reach.